**`AddMcp` on the authentication builder (MCP C# SDK)**

`AddMcp` serves the Protected Resource Metadata (PRM) document of a C# Model Context Protocol (MCP) server. Clients read that document to find the server's authorization servers and supported scopes. The call is chained after `AddJwtBearer`, and its `ResourceMetadata` option supplies the content. For a server at `http://localhost:3000/mcp`, the document appears at `/.well-known/oauth-protected-resource/mcp`.

```csharp
var issuer = "https://auth.example.com";
var mcpServerUrl = "http://localhost:3000/mcp";

builder.Services.AddAuthentication(JwtBearerDefaults.AuthenticationScheme)
.AddJwtBearer(options => { /* token validation settings */ })
.AddMcp(options =>
{
    options.ResourceMetadata = new()
    {
        Resource = mcpServerUrl,
        AuthorizationServers = { issuer },
        ScopesSupported = ["mcp:tools"],
    };
});
```